In code review, a teammate argues that a Claude fitness-plan generator's eval is safe to run with nobody watching because "the runner is hash-locked." That overstates what the hash does.

The Claude API skill's eval runner, `runner-scaffold.mjs`, records a sha when the user passes `--approve-harness`. This harness-integrity sha is a change detector for the files it digests: the runner, nearby lockfiles and whatever `_state.json.harness_paths` lists. It has no view of `node_modules/` or of unlisted files.

The security boundary sits elsewhere. When the hillclimb loop (`/claude-api hillclimb`, which tries new variants of the app round by round) allowlists the runner command for unattended rounds, that allowlist entry is the boundary. The review should examine the entry itself and treat the sha only as notice that a digested file changed.